**Q: I was skimming the tools for Zoom Canvas on the Claude marketplace and saw the word "block". Which tools use it?**

Two tools in the Zoom Canvas listing on the Claude marketplace have "block" in their names:

```
canvas_insert_block
canvas_delete_block
```

As the names indicate, `canvas_insert_block` is the one for inserting a block and `canvas_delete_block` is the one for deleting a block. The second is easy to confuse with `canvas_delete_file`, a separate entry in the same tool list whose name refers to a file instead of a block. Both block tools belong to a listing that describes connecting Zoom Canvas to Claude to create, find, edit and share documents.